# Troubleshooting: 403 error when continuing a conversation in Claude Code or the Claude Agent SDK

**Symptom.** Continuing an existing conversation returns a 403 error.

**Possible cause.** The conversation came from a different organization than the credential now in use. In Claude Code and the Claude Agent SDK, this can happen with any model.

**Fix.** Use a credential belonging to the organization where the conversation originated.

1. Unset any key or token from another organization. Do this first, since such a value can override your other credentials.
2. Pick a credential by environment. On your own machine, sign in to the originating organization. In a workload such as a CI job or a server, use that organization's Workload Identity Federation settings. If you have neither a sign-in nor federation settings for it, use one of its Developer API keys.
3. With no access to that organization at all, begin a new conversation.

**A similar case that produces no error.** Thinking blocks, which hold Claude's reasoning from earlier turns, are account-bound when produced by Claude Fable 5.2, Mythos 5.2, Opus 5.6, Sonnet 5.6, Sonnet 5.5 or Haiku 5.5. They work only in the producing account or a linked one. Elsewhere the API drops them unbilled, and the drop doesn't fail the request. The meaning of "account" varies by platform:

| Platform | Account |
| --- | --- |
| Amazon Bedrock | AWS account |
| Claude Models on Google Cloud (Google managed) | Google Cloud project |
| Claude API, Claude Platform on AWS, Claude Models on Google Cloud (Anthropic managed), Microsoft Foundry | Organization |